**`plugins/videosdk.client.ts`: the Nuxt 3 plugin in the Zoom plugin's guide**

`plugins/videosdk.client.ts` is the client-only Nuxt 3 plugin through which the Zoom plugin's framework-integrations guide loads the Zoom Video SDK. It imports `ZoomVideo` from `@zoom/videosdk` and uses `defineNuxtPlugin` to provide it under the name `zoomVideo`. A page such as `pages/video.vue` retrieves it as `$zoomVideo` from `useNuxtApp()` and calls methods like `$zoomVideo.createClient()`.

```typescript
// plugins/videosdk.client.ts
import ZoomVideo from '@zoom/videosdk';

export default defineNuxtPlugin(() => {
  return {
    provide: {
      zoomVideo: ZoomVideo,
    },
  };
});
```

```vue
<!-- pages/video.vue -->
<script setup>
const { $zoomVideo } = useNuxtApp();

// Use $zoomVideo.createClient() etc.
</script>
```